An inventory-forecasting tool is about to hand a long conversation from Claude Fable 5.1 to Claude Opus 5.5. The developer fears that the old model's reasoning will crash the request, or that she will pay for text the new model ignores.

Neither happens on the Claude API. Under preserved thinking, the feature that determines which returned thinking blocks a model can use, a block that the new model can't use never causes an error. The API drops it for that request and doesn't bill it.

There is one consequence to plan for: Claude answers without that reasoning. Claude Opus 5.5 can't read Claude Fable 5.1's blocks, so its forecast won't draw on them. She needs no filter. She changes the model ID, sends the full conversation with thinking intact, and can check `input_transformations` in the response for the list of dropped blocks.